**Q: My pipeline sometimes feeds garbage records to the Claude API, and I end up paying for a long explanation of why the record can't be processed. Nobody reads those! How do I cut them off?**

Use a stop-sequence sentinel. A sentinel is a distinctive marker string, such as `<CANNOT_REVIEW>`, and the pattern has two parts:

1. Instruct the model to emit the sentinel the moment it detects that it can't proceed.
2. Register that same string as a stop sequence, through the `stop_sequences` parameter, so that generation halts when it appears.

The instruction gives the model an early exit, and the registered stop sequence ends the response at that point. Together they keep Claude from spending output tokens on explaining the failure. A response that ends this way has a `stop_reason` of `stop_sequence`.